"Cancelled" is the single word that a backup-verification bot records when an administrator aborts a restore check. The bot uses async tools on the Claude Messages API, which let a slow call hold a `running` result until a later `tool_result` reports the outcome. The one-word note drops the job's identity and the findings collected so far.

A `failed` result that ends such a call early has `content` in three parts, in this order: what identifies the work, such as the job ID; any output that the application hasn't sent yet; and a closing text, `This tool call was stopped before it finished. Its outcome is unknown.`

```json
{
  "type": "tool_result",
  "tool_use_id": "toolu_01",
  "content": "Job 58: 14 of 40 volumes checked, no mismatches. This tool call was stopped before it finished. Its outcome is unknown.",
  "status": "failed"
}
```

The result doesn't halt the restore check, so the bot's code stops that separately.